The Claude Compliance API activity feed (`GET /v1/compliance/activities`) does not record credential values, client IDs or header names when a credential on an organization's MCP directory listing changes. What it can report for a credential action is the kind of credential involved: `client_id`, `client_secret`, `header` or `unspecified`. Those kinds are listed in the optional `credential_types` array of the `mcp_directory_server_updated` activity.